**Q: Opus 4.6 score on Harvey's legal benchmark?**

Claude Opus 4.6 scored 90.2% on BigLaw Bench, Harvey's benchmark for real-world legal work. The result came from Harvey's own testing during early access, when the company worked with the model before its public launch, and Anthropic reported it in an article dated February 9, 2026. According to that article, Claude Opus 4.6 was the first Anthropic model to break 90% on BigLaw Bench. Of the benchmark's tasks, 40% received perfect scores. Harvey's research team ran the benchmark alongside hands-on testing by experienced lawyers.